One Python script manages Claude's permitted hosts for two sister companies of a shipping insurer. It succeeds for the first company. For the second, whose Claude organization stores its data outside the US, adding or editing a rule does not work, even though the key has the `write:claude_tag` scope.

The limit can come from the organization itself. The rules are domain entries, which a Claude Tag Bundle uses to allow or block Claude's network requests to named hosts. In the Claude Tag API (beta, Claude Enterprise organizations only, beta header `experimental-claude-tag-2026-10-21`), some organizations can't add or update domain entries. These are called organizations with restricted changes, and they include ones that store data outside the US.

The script's author should treat create and update as operations that may be unavailable to a given organization, and check whether it has restricted changes before debugging the code.